Where should quality checks go when an AI tool writes much of the code? A freelance developer who builds booking sites for small hotels keeps asking himself this. He can't decide whether to spend his time on what he tells the tool or on inspecting what comes back.

The Code w/ Claude 2026 session "Measure twice, cut once: Closing the gap between AI intent and execution" names a check at each end. Its listing on claude.com describes two code quality guardrails:

1. **Upfront:** improving the input fed to Claude Code.
2. **Downstream:** core code reviews.

Applied to his work, the first guardrail means improving what he gives Claude Code before it starts. The second means reviewing the code afterward. The session's description includes both, so his two options appear there as separate stages of the same workflow.